**Counting tokens is not counting seconds**

Claude Platform offers two limits measured in tokens, and developers often reach for them when the real complaint is time. Neither one measures time directly.

The first is `max_tokens`, which the Claude API enforces on a single response. The model cannot see it. Its scope is wider than the visible reply: with thinking on, thinking tokens and tool calls count against it along with text. A low value can be used up before the answer begins, and the request then ends with nothing written for the user. For this reason `max_tokens` is a backstop, set above what healthy requests need. General advice on reducing latency sometimes presents it as an output limit, and even then it should not be turned down as a speed control.

The second is the task budget. Where `max_tokens` applies to one response, a task budget is a single allowance that every request in an agent loop draws from, and the model sees the remainder falling as it works. That visibility lets the model pace itself, which makes the budget a good match for loops that run unattended. It also carries a risk: a budget that is too tight can lead the model to stop early or to deliver a smaller version of the task.

Two further properties of a task budget affect design. It constrains elapsed seconds only indirectly, so it is not a deadline for a user who is waiting. Changing it while a task is under way also invalidates the prompt cache, the stored prompt prefix that later requests reuse, so the number is best settled before the loop starts.